**Missing `ttlMs` in MCP results (SEP-2549)**

`ttlMs` is the field that SEP-2549, "TTL for List Results", adds to Model Context Protocol (MCP) results such as `tools/list` to say how many milliseconds a response stays fresh. When a result arrives without it, clients SHOULD assume a default of `0`, meaning immediately stale, and rely on their own caching heuristics or on notifications. The rule exists for backward compatibility and matches how clients behaved before the proposal. SEP-2549 is a Final, Standards Track proposal created 2026-04-09, kept as a historical record; the current MCP specification holds the authoritative requirements.